Diligence, financing, or litigation: these are the places where the error comes to light if an agreement is signed with its IP allocation still unresolved, which makes that signature a "one-way door." The opposite mistake, raising a flag on an ambiguous clause that later proves fine, counts as a "two-way door." Anthropic's claude-for-legal repository gives this contrast in the ip-legal plugin's ip-clause-review skill as the reason for sending ambiguous clauses to an attorney.